Section 2, Grant of Copyright License, is the copyright clause of the Claude for Legal Individual Contributor License Agreement v2.2. Subject to the agreement's terms and conditions, the Contributor grants Anthropic, PBC and recipients of software distributed by Anthropic a perpetual, worldwide, non-exclusive, no-charge, royalty-free, irrevocable copyright license. The license allows them to reproduce, prepare derivative works of, publicly display, publicly perform, sublicense, and distribute the Contributions and such derivative works.